The Project coordinator setting relates to the redesigned Claude projects beta on Team and Enterprise plans. As that setting rolls out, Owners can turn on projects in Organization settings > Projects. After an Owner has done so, a member gets started by opening Projects in the sidebar, on the web or in the Claude desktop or mobile app, and selecting New project.